Stopping uploads is only part of a no-files rule on Claude Platform on AWS. With `aws-external-anthropic:CreateFile` denied, the routes `GET /v1/files`, `GET /v1/files/{id}`, `GET /v1/files/{id}/content` and `DELETE /v1/files/{id}` are still not denied. Where the workspace must never hold files, extend the IAM Deny to the actions that authorize those routes: `aws-external-anthropic:ListFiles`, `aws-external-anthropic:GetFile` and `aws-external-anthropic:DeleteFile`.